While reviewing a pull request for a recipe-planning assistant, a developer notices that a teammate added a dated string, `compact-2026-09-04`, to the app's Claude API requests. She wonders what it is for and whether it can be removed.

The string is a beta header. On the Claude API, beta headers open access to experimental features and new model capabilities before those become part of the standard API. This one belongs to on-demand compaction, which the teammate uses to summarize a week of meal-planning chat when the user starts a new week.

In that feature, the app sends the conversation with `"compaction": {"type": "summarize"}`, and Claude answers with a signed `compaction` block that stands in for the earlier messages. On-demand compaction is in beta on select models, so the header has to stay, both on the summarizing call and on each later request that includes the block.